**How to find and rerun a launch demo from anthropics/claude-code-playground**

Anthropic's DevRel team keeps the demos shown at model launches in the `launch-demos/` directory of the GitHub repository anthropics/claude-code-playground. The steps below lead from a demo seen at a launch to an attempt at running it again.

1. **Start from the model.** Folders are arranged by model first and by demo second, so identify which model's launch featured the demo.
2. **Open the demo's folder.** Substitute the model and the demo name into the path pattern:

   ```
   launch-demos/<model>/<demo-name>/
   ```

3. **Read the entry.** Every entry follows one template, `_template/README.md`, so different demos are written up to a common pattern.
4. **Use the prompt and setup as given.** The exact prompt and the setup are included so that readers can reproduce what was shown.
5. **Look for a transcript link.** An entry links to a transcript where one can be shared. The link is conditional, so an entry may come without one.

A rerun may not succeed. The repository's README states that its entries come as-is, with no support and no guarantee that they still work, and that examples may break as Claude Code, the Claude API and the models change. It also says that outside contributions are not yet accepted, and that issues and pull requests from outside Anthropic may be closed without review.